A team can compare the duration of its standard tasks before and after it adopts agentic coding, and Anthropic calls that measure time-to-completion. Teams whose DevOps practices are mature also correlate adoption with the speed at which features get delivered, which Anthropic labels sprint throughput. Both measures are described in the "Measuring ROI" (return on investment) chapter of "Scaling agentic coding across your organization".